**`Empty list of domains is ambiguous`**

`allowed_domains: Empty list of domains is ambiguous. Provide at least one domain or null.` appears in a 400 `invalid_request_error` from Claude Managed Agents (beta header `managed-agents-2026-04-01`) when a web tool's domain list has no items. The ban on empty lists covers `allowed_domains` and `blocked_domains` on both `web_search` and `web_fetch`. Add at least one domain, omit the field, or send `null`. This Python config entry is rejected:

```python
{"name": "web_search", "allowed_domains": []}
```